A `found` value in `sensitivity_labels.type` comes with `labels`, a list of up to 16 Microsoft Purview sensitivity labels that Anthropic found in an upload. It appears in file frames, which the beta file checks of Claude Enterprise Inference hooks send to an AI security server. The server compares each `label_id` with the GUIDs of the labels its rule blocks and denies on a match. Because the list can be empty or incomplete, failing to match doesn't show that the file is free of those labels. An empty `labels` calls for the policy for unlabeled files.